Project numbers are the identifiers wanted for Google Cloud projects that use Claude, alongside IDs for AWS accounts, Azure subscriptions and the company's other Claude organizations that use it. The same form wants a security contact on the company's email domain who can be reached 24/7. It asks too whether outsiders use a product that the company built on Claude, whether they can prompt the model, and for a product link and brief description. The form is Anthropic's Verification Portal application from a vendor's link, for zero data retention or the beta Enterprise Frontier Safeguards.